Last time, a guessed version number in the requirements broke the build of a weather-briefing tool for sailors, because no such release existed. Now its developer is moving the tool's Python client for Claude to 1.x and wants a number that will install.

The published releases of the `anthropic` Python SDK can be listed with either of these commands:

```bash
pip index versions anthropic
curl -s https://pypi.org/pypi/anthropic/json
```

With the second command, the versions are the `releases` keys in the returned JSON. Running one of them before writing the pin confirms that a 1.x release is actually published, and the newest 1.x in the list is the one to use. If no 1.x release appears, the developer stops there and leaves the requirement unchanged, since a pin to an unpublished version would be uninstallable.